**What comes back after deleting a chat with the Compliance API?**

The response for deleting a Claude chat is a `ChatDeleteResponse` object. Its `type` field is optional and holds a constant string, `"claude_chat_deleted"`, which is also the default value and serves as confirmation of the deletion. Its `claude_chat_id` field is a string giving the ID of the chat that was deleted. A deprecated `id` field repeats that same ID. With placeholder IDs, the shape looks like this:

```json
{
  "type": "claude_chat_deleted",
  "claude_chat_id": "<ID of the deleted chat>",
  "id": "<ID of the deleted chat>"
}
```